The `inference_geo` field takes one of two values, `"us"` or `"global"`, and fixes the inference geo of an agent in Claude Managed Agents (beta). Java and PHP spell it `inferenceGeo`, while C# and Go use `InferenceGeo`. It is written next to `id` in the object form of `model`. Left unset, it hands the decision to the workspace: each model request uses whatever the workspace's default inference geo is when that request is served. A model that doesn't support the field causes a 400 error.

```json
{"id": "claude-opus-5-6", "inference_geo": "us"}
```